**How to list preservation events from the Compliance API Activity Feed**

When Access Transparency is enabled for your Claude Platform organization, Anthropic writes a `cmek_preserve` event each time it preserves content, meaning that it keeps the content beyond the standard retention window. These steps retrieve and read those events.

1. Query the Activity Feed and filter on the activity type. The environment variable holds your Compliance Access Key, and the Compliance API must be on.

```bash
curl --fail-with-body -sS -G \
  "https://api.anthropic.com/v1/compliance/activities" \
  --data-urlencode "activity_types[]=cmek_preserve" \
  --data-urlencode "limit=50" \
  -H "x-api-key: $ANTHROPIC_COMPLIANCE_ACCESS_KEY" \
  -H "anthropic-version: 2026-10-21"
```

2. Pass the results to the parser that you already use for `anthropic_access` events, which record human views of your content. Both event types have the same fields, and `type` is the only difference in shape.

3. Read the two timestamps separately. On a preservation event, `accessed_at` is the moment the content was preserved. The `created_at` value is the moment Anthropic recorded the event, and the event usually appears in the feed shortly after that.

4. Allow for delivery time. Both event types arrive within 2 business days of the access or preservation, so the feed is not suited to real-time alerting.

5. Overlap your windows if you repeat the query on a schedule with `created_at.gte` and `created_at.lt`. The feed's ordinary 1-minute indexing lag does not apply to these two types, and an event can surface as late as 2 business days after its `created_at`. Make each window overlap the previous one by 2 business days or more, so that a late-indexed event is still collected.